**Cost of Claude in Slack for particular Slack members**

To see what specific people's use of Claude Tag (Claude in Slack) cost, a Claude Enterprise organization identifies them by Slack user ID, for example `U0123ABCDEF`; a claude.ai user ID is the wrong identifier here. The filtered result omits all non-Claude Tag usage and any Claude Tag usage without a single attributed user. In the Claude API's legacy Get Cost Over Time report, which needs a `read:analytics` key, `group_by[]=claude_tag_user_id` splits values by user, and the filter itself is `claude_tag_user_ids[]`.

```
GET /v1/organizations/analytics/cost_report?starting_at=2026-03-01T00:00:00Z&claude_tag_user_ids[]=U0123ABCDEF&group_by[]=claude_tag_user_id
```